On an Enterprise plan, Claude Code artifacts can be deleted automatically after a chosen period, and a shared artifact can have a different period from one that only its author can see. Artifacts are live web pages published from a session to claude.ai. The two retention periods, one for private and one for shared artifacts, are configured in claude.ai under **Organization settings > Data and privacy**, not on the Artifacts settings page.